One exception tied to models and one tied to the delivery route: those are the limits on the data handling eligibility of PDFs processed by Claude. The model exception belongs to zero data retention, where Covered Models are subject to restrictions. The route exception belongs to HIPAA, which extends to documents placed inline in a Messages API call and stops short of documents supplied with the Files API. Within those two limits, the feature named PDF support on Claude Platform is eligible for both zero data retention and HIPAA readiness.